The bill for a math tutoring app jumps whenever a student taps a "think harder" button deep in a session. The button flips the request's top-level effort setting on the Claude Messages API. That change invalidates the cached messages, while the cached system prompt survives.

Anthropic's October 2026 test shows the split on a 101,000-token conversation with the 5-minute prompt cache, automatic caching, and a breakpoint on the system prompt. Effort moved to `low` on Claude Fable 5.1 and Claude Sonnet 5.5, and to `high` on Claude Opus 5.5 and Claude Haiku 5.5. On all four models, the request read only the 20,000-token system prompt and wrote the other 81,000 tokens again. A per-message effort change in the same test read all 101,000 tokens and wrote none, so the button should make that kind of change.